So that a map can mirror how a person thinks about a subject, its nodes are positioned by dragging on the canvas. Deciding which concepts to include is handled per node through a checkbox or toggle. For broader operations there are buttons: one resets, one clears the edges, and one runs an auto-layout of the force-directed kind. These controls are listed in the concept-map template that the playground skill of Anthropic's Playground plugin uses.